The Zoom Apps SDK, published on npm as `@zoom/appssdk`, lets developers build mail plugins that run inside the Zoom client. Its mail features work only in the Mail tab, according to the Zoom Mail reference (`zmail-sdk.md`) in the partner-built Zoom plugin for Claude. An app can see where it is running from the response to `sdk.config`, whose `runningContext` will be "mailTab" inside Zoom Mail:

```javascript
let sdk = window.zoomSdk;

const configResponse = await sdk.config({
  popout: true,
  capabilities: ['insertContentToMailActiveEditor'],
  version: '0.16'
});

console.log('Running in context:', configResponse.runningContext);
```